**Q: What is the Bird plugin for Claude?**

Bird is a plugin listed in the Claude marketplace that gives Claude ways to communicate with people. With Bird connected, Claude can send email, SMS and WhatsApp messages, place phone calls, verify users, and run an agent's inbox. The tagline on Bird's marketplace page sums it up as "Send email, SMS, and WhatsApp, place calls, verify users, and run your agent's inbox". Bird's own description of itself on that page is "the communications infrastructure AI agents operate." In practice, the plugin covers both outbound contact, such as messages and calls, and inbound work, such as answering mail that arrives in an agent's inbox.